**Q: I use Anthropic Sandbox Runtime (srt) as a library. My understanding is that `SandboxManager.initialize()` works on Windows like anywhere else, and that I can run the install from code. True?**

Both points hold. After the one-time Windows install, `SandboxManager.initialize()` and the `srt` CLI work as on other platforms. On Windows, `initialize()` also verifies that two things are live: the `srt-sandbox` account that sandboxed commands run under, and the Windows Filtering Platform (WFP) fence that restricts that account's outbound traffic. If they are not live, it fails with an actionable error.

For programmatic setup and removal, the package exports `installWindowsSandbox()` and `uninstallWindowsSandbox()`. Windows support is alpha.